Someone who has never used Markdown can still write a custom skill for Claude, because the instructions may be nothing more than plain paragraphs. Headings, lists, and bold text are available through Markdown for authors who want them. As for what to say, four kinds of material are useful: procedures laid out step by step, sample inputs with their outputs, templates or rules about formatting, and edge cases Claude should handle. All of this goes in the body of the skill's `SKILL.md` file, below the frontmatter.